**Q: My `/ip-legal:clearance` run listed no similar trademarks. I had no search tool connected, but an empty list still means we can adopt the name, doesn't it?**

No. The clearance skill in the ip-legal plugin of Anthropic's claude-for-legal repository treats this exact case as its own outcome: no similar marks were found, but no database search actually ran. Its recommended next step is that a full search is required before adoption, and the output must name the databases that need to be searched. With nothing connected, the skill says so and proceeds with the likelihood-of-confusion factor analysis only, so the empty list tells you nothing about what is registered. Even after a real search, the skill never concludes that a mark is clear.